Use on any system other than its own support-desk example had not been tried on a real model, according to the README of Anthropic's single agent loop kit (anthropics/single-agent-loop-kit). The same held for beginning in a repo without an eval, for eval tasks t18 and t19, for the example's finished `single_loop/` version, and for two steps, merge and upkeep. The skill's steps were also reworded after the second real-model run, and the README reported that the new wording had not yet been followed by any session.